**Partial reads caused by second-hand references**

A file that is mentioned only inside another referenced file is at risk of being read in part. Claude might run something like `head -100` on it, see only a preview, and continue with gaps in what it knows. Authors of Agent Skills avoid this by giving all reference files their own link in `SKILL.md`, the file holding the Skill's main instructions, so none has to be reached through an intermediate file. The guideline is called keeping references one level deep.